**Getting an input file in front of an agent on your infrastructure**

Suppose each session needs a different data file, and the agent's tools run in a self-hosted sandbox in the Claude Managed Agents beta. First record where the file lives in the session's `metadata`. When the work is claimed, have the spawn script or the handler for `ant beta:worker poll --on-work` fetch the session and read that `metadata` back. Then copy the file into the working directory ahead of the first tool call. This record, retrieve and copy sequence is called staging files for a session.